Sofia, a platform engineer, inherited a wiki table listing who made which key, and she suspects it is out of date. For Compliance API keys, Anthropic's Get effective organization settings endpoint (`GET /v1/compliance/organizations/{organization_id}/settings`) supplies the list. Its `api_keys` array covers the Compliance API keys configured for the organization hierarchy, and the example entry looks like this:

```json
{
  "id": "id",
  "created_at": "2019-12-27T18:11:19.117Z",
  "created_by_id": "created_by_id",
  "is_active": true,
  "name": "name",
  "scopes": [
    "string"
  ],
  "expires_at": "2019-12-27T18:11:19.117Z",
  "type": "compliance_api_key"
}
```

From these fields she can rebuild the table: `id`, `name`, the creator in `created_by_id` (which can be null), the `scopes` array of strings, the two dates and `is_active`. She cannot recover a lost key this way, because key secret values are never included.